**Q: What stops design-space-explore from generating thousands of variants?**

An approval gate does. In the Claude for Manufacturing plugin, the `design-space-explore` skill generates nothing until the engineer confirms the variant plan: the parameters to vary, their ranges, and the resulting variant count. The skill calls this its "one real chance to prevent a runaway job," because a live CAD connection to Autodesk Fusion generates 3,000 low-value variants exactly as easily as 30 good ones. Counts grow quickly when parameters combine, and five parameters at five values each already gives 3,125 combinations. For that reason, the skill tells Claude always to show the count and get confirmation before the batch runs.